**Worked example: a trail-finding connector reaches a Team plan organization**

Priya asks Claude to find a trail to hike this weekend. She names no app, and she doesn't have to: Claude can suggest a connector (an MCP server that links Claude to a service) whenever a request needs one, connected or not, and only shopping requests require the user to name it. A connector for a trail-finding app fits her request.

Priya is chatting on her company's Claude Team plan, though. In chat on Team and Enterprise plans, suggestions come only from connectors the organization has added, and hers has added none for trails.

She opens the Connectors Directory and finds one. Because she has no permission to enable connectors, the entry offers **Request** rather than a connect action. She selects it, the request goes to the organization's Owners, and the button turns into **Requested**.

Marco, an Owner, sees the request in the **Requests** tab under **Notifications** in **Organization settings**. It also appears under **Requested by your team**, above the connector list in **Organization settings > Connectors**. He could dismiss it from either place, but he enables the connector for the organization.

The next time Priya opens the directory, Claude shows her the result. One step remains for her: on Team and Enterprise plans, the Owner adds the connector, and each member then connects with their own account. On an Enterprise plan, a member whose custom role includes managing the organization's libraries could also have added it.